**Q: I'd like to let Claude Code try a risky refactor. Is there an undo that puts absolutely everything back?**

There is an undo, but it doesn't cover everything. In a local terminal session, run `/rewind`, or press `Esc` twice on an empty prompt, to open the rewind menu. From there you roll the code, the conversation, or both back to an earlier prompt, which makes it low-risk to try the bolder approach first.

The menu relies on checkpoints, and those cover only the files Claude edited with its own file tools in your main conversation. A file that only a Bash command touched isn't restored. Checkpoints work alongside git rather than replacing it, so keep using git during that refactor.